To speed up an insurance-claim summarizer, a developer plans a simple experiment: run all test claims at one setting in the morning, at a second setting after lunch, and at a third in the evening, then compare the timings.

The setting under test is effort on the Claude API, which controls how many tokens the model spends on thinking, text and tool calls. Trying several levels on an eval, a scored set of representative tasks, is the right approach and is called a sweep. The schedule is the flaw. Seconds depend on traffic load, time of day and the network, so running levels back to back in blocks mixes those conditions into the result.

When comparing effort levels in seconds, interleave them in time instead of finishing one level before starting the next. For example, run a claim at each level in turn, then move to the next claim.